**Bringing a screen share into view**

To display a share that has just begun, a Custom UI app on the Zoom Meeting SDK for Windows acts on its share render, the separate child window kept hidden until then. First `SetShareSourceID(shareSourceID)` points it at the share. `Show()` then makes it visible, and `SetViewMode()` is called with either `CSM_FULLFILL` or `CSM_LETTER_BOX`. According to the partner-built Zoom plugin in the anthropics/knowledge-work-plugins repository, the app learns that sharing has started, and so runs these calls, via `onSharingSourceNotification`.